**Flashcards: five details of Claude's thinking that are easy to mix up**

These cards concern thinking, the Claude Platform feature that lets Claude reason before it responds.

**Front:** What is preserved thinking?
**Back:** The set of checks applied to thinking blocks that an application returns from earlier turns. The checks settle whether Claude can use those blocks. Altering the system prompt, tools or earlier messages can invalidate later blocks.

**Front:** Which AWS offering lists thinking for Managed Agents?
**Back:** Claude Platform on AWS, which lists it for the Messages API too. Amazon Bedrock and Amazon Bedrock (bedrock-runtime) list the Messages API alone.

**Front:** How is thinking offered on Microsoft Foundry and on Claude Models on Google Cloud (Google managed)?
**Back:** Through the Messages API, for all models. Neither platform shows Managed Agents for thinking.

**Front:** Does thinking rule out zero data retention?
**Back:** No. Requests to `/v1/messages` with `thinking` are eligible. The caveat is that Covered Models come with restrictions.

**Front:** Which combination of organization and header produces a 400 error?
**Back:** A HIPAA-enabled organization sending the `thinking-display-titles-2026-12-01` beta header. It is the header for thinking titles, the brief status lines displayed while Claude thinks, and those titles aren't HIPAA eligible.

A study tip: the second and third cards describe four platforms with an identical listing. Both Bedrock variants, Foundry and the Google-managed offering all provide thinking on every model through the Messages API, with no Managed Agents entry.